After three weeks of visiting hospital clients, a medical equipment salesman named Devon has several loose ends. He wants to know whether he has been paid back, which receipts belong to which journey, and how his spending has shifted over time. His records are in Expensify, and he would like to ask about them in ordinary sentences.

The Expensify MCP server, listed in the Claude marketplace, covers these questions. It connects Claude directly to a user's Expensify account, and that connection has to be in place first. Once it is connected, Devon can ask questions directly from Claude about nine subjects: expenses, reports, reimbursements, receipts, trips, chats, tasks, invoices, and spending trends.

His question about being paid back falls under reimbursements, his travel paperwork under receipts and trips, and the change over time under spending trends.